Smart reports are Anthropic's beta feature for Claude Enterprise plans that shows the work getting done with Claude, its cost, and session friction. Anthropic states a limit on their use: the reports are for understanding adoption. In the company's words, they "aren't designed and should not be used for evaluating individual performance or making employment decisions." This warning accompanied the beta announcement of September 10, 2026.